Code that parses the response to `POST /v1/organizations/plugins/{plugin_id}/versions` in the Claude Enterprise Plugins API should tolerate nulls in the scan result, because a new upload's `content_scan` can read `{"status": "processing", "assessment": null, "reason": null}`. Alongside it come an `id` starting with `pluginver_`, the parent `plugin_id`, `created_at`, `created_by`, `release_notes`, `manifest_version`, `display_name`, `description`, `components` and `reach`. The whole object has the `type` value `plugin_version`.